Before his team adopts a review command, Tunde, a platform engineer, wants to know which tools it is allowed to use and how the words typed after it reach the prompt.

For the `review-pr` command of the PR Review Toolkit plugin, the answer is in the frontmatter, the settings block at the top of `plugins/pr-review-toolkit/commands/review-pr.md` in anthropics/claude-plugins-official:

```
---
description: "Comprehensive PR review using specialized agents"
argument-hint: "[review-aspects]"
allowed-tools: ["Bash", "Glob", "Grep", "Read", "Task"]
---
```

The allowed tools are `Bash`, `Glob`, `Grep`, `Read` and `Task`. The argument hint `[review-aspects]` indicates what may follow the command name. Those aspects are optional, and the body of the file receives them through `$ARGUMENTS`:

```
**Review Aspects (optional):** "$ARGUMENTS"
```